**Say a malicious server gets past the ownership checks and ends up in the MCP Registry. Is it stuck there, or can someone pull it?**

It can be pulled. The maintainers of the MCP Registry, the official metadata repository for publicly accessible Model Context Protocol (MCP) servers (in preview), can manually remove spam or malicious servers. To learn what content is removed, read the registry's Moderation Policy, which gives the details. Manual takedown sits alongside two other spam prevention mechanisms: namespace authentication, which requires publishers to verify ownership through GitHub, DNS or HTTP challenges, and strict character limits with regex validation on free-form fields.